**File-editing and code-running agents built on Claude Sonnet 4 or earlier**

An agent written for Claude Sonnet 4, or for an earlier Sonnet such as Claude Sonnet 3.7, may edit text and run code through tools that need updating for Claude Sonnet 5.6. Those are the text editor and code execution tools. Its Messages API response handling has one more case to cover after the migration, namely the stop reason tied to the context window.